It is the end of the day, and a developer at a market-research firm is watching an agent compile a competitor report in a Claude Managed Agents session. She attached with the ant CLI's `ant beta:sessions connect` command (version 1.32.0 or later). She has left the terminal open for hours out of worry that quitting would kill the job or lose the conversation.

She can leave safely. In the terminal view, Ctrl+C detaches from the session, and Ctrl+D does the same when the input line is empty. Detaching leaves the session running. In the morning she runs the same command with the same session ID, and it loads the session's full history, including what happened while she was away:

```bash
ant beta:sessions connect sesn_011CZkZAtmR3yMPDzynEDxu7
```